A Rust service that categorizes bank-statement lines for a budgeting app needs three outcomes when the Claude API returns an error: slow down on 429, set the item aside on other 4xx statuses, and log whatever remains. The Rust SDK expresses these as guards on `CallError::Api`, the variant for error responses:

```rust
match err {
    CallError::Api(error) if error.kind() == ApiErrorKind::RateLimit => { /* 429 */ }
    CallError::Api(error) if error.is_client_error() => { /* other 4xx */ }
    CallError::Api(error) => { /* remaining error responses */ }
    _ => {}
}
```

`kind()` picks out one status, `is_client_error()` matches every 4xx, and the unguarded arm matches every error response. Order matters because the first match wins. For a status with no `ApiErrorKind` variant, compare `error.status()`.